A skateboard brand markets itself as relaxed and friendly, yet its support replies range from stiff legal phrasing to strings of exclamation marks, depending on who is on shift. The developer's workaround so far is a shared sheet of approved sentences that few agents open.

A customer support chatbot built with Claude on Claude Platform fits this need. Claude can be instructed to consistently represent a brand's tone and values, whereas human agents might vary in their communication styles. Anthropic names a consistent brand voice as one indicator for automating portions of support with Claude.

In practice, the developer writes instructions for Claude that describe how the brand sounds and what it values: casual wording, short replies, and honest advice for beginners. Drafting a sample conversation word for word helps settle the tone, response length and level of detail.